**How many elements does fraud have in the claude-for-legal claim chart? I keep seeing different counts.**

The count depends on the formulation. The claim-chart skill in Anthropic's claude-for-legal repository describes the fraud baseline as nine elements, often condensed to five. It then records three state variations. Delaware uses five elements under *Stephenson v. Capano Dev.*, 462 A.2d 1069 (Del. 1983). California follows the CACI 1900 formulation, also five elements, in which reliance must be "justifiable." For New York the skill notes two points: fraud has to be pleaded with particularity under CPLR 3016(b), and scienter is treated as a distinct element.